A Team or Enterprise member who signs in to claude.ai with `/login` gets no skills from non-connector MCP servers in Claude Code when the organization has configured nothing, and the same is true on cloud providers. For Team and Enterprise plans this lasts until January 21, 2027, the day the default switches to on. This is the behavior of the managed key `disableDirectMcpSkills` when it is left unset.